**Wrap-up checklist for `/claude-api hillclimb`? Order matters to me.**

`/claude-api hillclimb` iteratively improves a Claude-powered app against a fixed eval. When the loop ends:

1. Put the codebase at the version that won on the test score, which may not be the last version tried.
2. Rewrite `narrative.md` one final time, with the final status table on top and the executive summary below it.
3. Regenerate `report.html` one final time, with either the full or the lite builder. This file is the place to look for per-case detail.

The `narrative.md` rewrite comes before the `report.html` regeneration. In parallel, a short text report is produced as a companion to `report.html`, either in the pull request description or as a markdown file.